**`ssh` wrappers for Claude Desktop on Windows**

An `ssh` wrapper is a program that Claude Desktop runs in the role of `ssh` for SSH remote sessions, placed first on the user's `PATH` or named in the `sshClientPath` setting. On Windows, the wrapper must be an `.exe` file. Claude Desktop doesn't run a wrapper that is a `.bat`, `.cmd`, or `.ps1` file.